**This morning's `axt-verify run` summary lists a couple of events as "pending". Should I be worried, and do I need to re-submit them somehow?**

For a fresh event, pending is normal and needs no action. In the Access Transparency transparency log (beta), Anthropic publishes checkpoints, signed statements that commit to the entries so far. An event is pending when its index lies beyond the latest published checkpoint. That is expected for a short time after the event appears.

`axt-verify run` tracks it for you. It records the event, then verifies it on a later run once a checkpoint covers its index. The wait has a limit: if coverage takes longer than 24 hours, the event is failed, which is a verification failure with exit status `1`.